Fatima, an independent consultant, has finished a design document for the Model Context Protocol (MCP), and a working group supports it. She is not a member of the `modelcontextprotocol` GitHub organization and cannot open a pull request on the specification repository.

The Specification Enhancement Proposal (SEP) process covers her case. One of the working group's leads, or the sponsor (the Maintainer or Core Maintainer acting for the sponsoring group), opens the pull request and names Fatima as the author. Numbering works as usual, with the SEP taking the number of that pull request: if it is PR #1850, the file becomes `seps/1850-<slug>.md`. Fatima remains responsible, along with the sponsor and the sponsoring group, for moving the SEP forward.